**Connect token versus setup token on a Claude Enterprise MCP tunnel**

*Two tokens for one tunnel seems redundant. Aren't they the same credential with different expiry dates?*

They grant different things. The connect token is what a tunnel client uses to connect to the tunnel and receive its requests, and requests fail once it expires. You renew it by having an Owner create a new one, which you then swap in for the old token. The setup token serves the setup component of the tunnel stack, allowing it to add, view, and revoke the tunnel's certificate authorities (CAs). Its upkeep runs the other way: an Owner revokes it after setup, because a running Claude Enterprise MCP tunnel install doesn't need it.